**How to choose and label reference images before a QuickDesign generation**

QuickDesign's command-line tool drives AI image and video generation, and its Claude skill, published in the anthropics/claude-plugins-community repository, includes a guide to the multi-reference pattern. Both `nano-banana-2` (image edit) and Seedance 2.0 R2V (reference-to-video) accept several photos through repeated `--reference-image` flags and read them in submission order as `@Image1`, `@Image2` and so on. The guide closes with a checklist for Claude to run before generating anything. Its first steps concern the references themselves.

1. **Find out what was uploaded.** Claude goes back through the user's messages to see which reference images the user actually supplied. This comes first on the checklist, ahead of any image or video generation.
2. **Count the references by role.** The subject's identity gets one reference. A product or prop gets as many angles as the user provided, which the checklist puts at typically 1 to 3. The guide adds that passing the avatar twice does not strengthen identity and only confuses the model.
3. **Check the labels.** Every attached image must be named in the prompt by its `@ImageN` label, since attaching files alone does not tell the model how to use them.

A command with one identity photo and two product angles looks like this:

```bash
quickdesign image generate \
  --model nano-banana-2 \
  --reference-image /path/to/avatar.jpg \
  --reference-image /path/to/product-side.jpg \
  --reference-image /path/to/product-top.jpg \
  --aspect-ratio 9:16 \
  --resolution 2K \
  --prompt "@Image1 holds a sneaker matching @Image2 exactly (replicate the stitching pattern visible in @Image3)..." \
  -o ./edit.png --wait
```

Here the avatar is `@Image1`, the side view is `@Image2` and the top view is `@Image3`, and the prompt mentions all three.